**Can I start a math-proof run in a normal Claude Code session and walk away for the afternoon?**

Not in Claude Code's default permission mode. During a run of Anthropic's math-proof plugin, that mode asks you to approve file writes. In `/math-proof:siege` it also asks you to approve the shell commands issued by the judge, the sub-agent that directs each round; these are short Python checks and file copies. So either stay within reach to answer the prompts or use the unattended `claude -p` form, whose `--dangerously-skip-permissions` flag should be used only in a disposable container or VM as a non-root user. Apart from approvals, type nothing while the run is going.